**Do I lose any model choices for the Managed Agents toolset if I use Claude Platform on AWS instead of the Claude API?**

You don't. Support for the agent toolset is the same on both: you reach it through the Managed Agents API, its status is beta, and it is offered with all models. An agent built on `claude-opus-5-6` or `claude-sonnet-5-6` with built-in tools such as `bash`, `edit` and `web_fetch` is therefore covered on either platform.

Be careful not to confuse Claude Platform on AWS with Amazon Bedrock, which is a separate platform. Bedrock also has Claude Managed Agents in beta for all models, but without the web fetch and web search tools.